**Decision guide: what happens when you edit an `anthropic_beta_memory` resource**

In the Anthropic Terraform provider (public beta), `anthropic_beta_memory` manages a memory, a text document at a path inside a memory store. Different edits have different consequences, so check which case applies before running `terraform apply`.

**If you point the memory at a different store,** expect a replacement. `memory_store_id` (`memstore_...`) names the store in which the memory is created and cannot be updated in place. Terraform destroys the resource and re-creates it.

**If other tooling needs a lasting reference to the memory,** give it the read-only `id` (`mem_...`). That ID stays the same when the memory's path changes, and it is the value passed to retrieve, update or delete the memory.

**If you need extra beta header values,** list them in the optional `betas` argument. They are sent in the `anthropic-beta` header in addition to `agent-memory-2026-07-22`, which is always sent, and the provider's own `betas`. A change to this list alone updates the resource in place.

**If the API stops accepting one of those values,** correct the list and run:

```shell
terraform apply -refresh=false
```

**If the update should go through only when the stored memory is in an expected state,** set the optional `precondition`, the condition that the memory must meet for the update to apply. A failed condition makes the request fail with HTTP status 409.

**If the update should apply whatever is stored,** omit `precondition`, and the update is unconditional.